**Q: Building an orchestrator on the Claude API with a few specialist subagents. Where should my effort go: the system prompt or the tools?**

Put it into the tools. A subagent is a specialized helper that Claude can hand part of a task to, and your job is to make subagent tools available and describe each one well in its tool definition. Anthropic's prompting guidance for current models (Claude 4.6 and later, plus Claude Haiku 4.5) says that Claude's latest models recognize when delegating would help and do it proactively, so a line saying "delegate this" isn't required. The thing to watch is overuse: Claude Opus 4.6 has a strong tendency to spawn subagents, and Claude Opus 5 delegates more readily than prior models.